**A dead MCP server produces no exception in the Agent SDK**

An application can wrap its whole Claude Agent SDK loop in error handling and still miss that a tool server never came up. Connection failures of MCP servers, the external tool providers an agent uses, are reported as status values and not as exceptions, in both TypeScript and Python. To catch them, inspect the init message:

```typescript
if (message.type === "system" && message.subtype === "init") {
  const unavailableServers = message.mcp_servers.filter(
    (s) => s.status === "failed" || s.status === "needs-auth"
  );
}
```

This check finds what a catch block around `query()` cannot.